**Worked Example: A Movie Poster Under canvas-design**

Suppose a user asks for a poster for a movie. The canvas-design skill, one of the skills in Anthropic's anthropics/skills repository, gives Claude instructions that apply to each decision along the way.

*What tone should the poster take?* The skill addresses this case directly. Even when the request concerns a movie, game or book, the approach should remain sophisticated, as it should for any type of content. The poster is meant to be art, "not something that's cartoony or amateur."

*Where does the movie come in?* Claude has already written a design philosophy, a generic statement of aesthetic direction, and that text supplies the aesthetic language. The topic deduced from the request supplies what the skill calls the soul, conceptual DNA woven invisibly into form, color and composition. Someone who knows the subject should sense the reference intuitively, while another viewer sees a masterful abstract composition. The skill likens this to a jazz player quoting a different song, caught only by listeners in the know while all of them enjoy the music. The reference adds depth and does not announce itself.

*What does the surface look like?* Claude is told to borrow the visual language of systematic observation: densely accumulated marks, repeated elements or layered patterns that reward sustained viewing. Sparse, clinical typography and systematic reference markers suggest that the poster could be a diagram from an imaginary discipline.

*How large is the lettering?* Context decides. Text stays minimal and visual-first, anywhere from whisper-quiet labels to bold gestures, much as a punk venue poster might use bigger, more aggressive type than a minimalist ceramics studio identity. A thin font is the choice most of the time.